The Anthropic SDK for TypeScript (`@anthropic-ai/sdk`) is mostly generated code, meaning that a code generator produces most of it. Its CONTRIBUTING.md says that modifications made by hand are persisted between generations. It also warns that such modifications may result in merge conflicts between the manual patches and the changes that come from the generator.